`onUserJoin` is the `IZoomVideoSDKDelegate` callback in which the Zoom plugin's video-sdk/linux skill subscribes to the video of joining participants in the Zoom Video SDK for Linux. It receives an `IZoomVideoSDKUserHelper*` and a `userList` of type `IVideoSDKVector<IZoomVideoSDKUser*>*`. The skill iterates with `GetCount()` and `GetItem(i)`, and subscribes each user's video pipe at `ZoomVideoSDKResolution_720P`, passing `videoDelegate`.

```cpp
virtual void onUserJoin(IZoomVideoSDKUserHelper* pUserHelper, 
                       IVideoSDKVector<IZoomVideoSDKUser*>* userList) override {
    int count = userList->GetCount();
    for (int i = 0; i < count; i++) {
        IZoomVideoSDKUser* user = userList->GetItem(i);
        // Subscribe to user's video
        user->GetVideoPipe()->subscribe(ZoomVideoSDKResolution_720P, videoDelegate);
    }
}
```